Quick entry, the Claude Desktop feature that opens Claude from any app on a Mac, relies on three macOS permissions. Screen recording is required to capture screenshots and share application windows. Accessibility is required for quick entry functionality. Speech recognition is required for voice dictation, which is limited to macOS 14 and later. All three can be reviewed or changed in System Settings > Privacy & Security.